**Usage items and cost items reports**

A cost items report, typed `BetaAnalyticsCostItemsReportPageCursor`, is fetched with a GET request to `/v1/organizations/analytics/cost`. A usage items report, typed `BetaAnalyticsUsageItemsReportPageCursor`, is fetched with a GET request to `/v1/organizations/analytics/usage`. In the Anthropic TypeScript SDK the sub-resource names repeat the last path segment, which gives the beta methods `cost.list` and `usage.list` under `client.beta.organization.analytics`.

```ts
// Cost items
client.beta.organization.analytics.cost.list({ ...params })
// Usage items
client.beta.organization.analytics.usage.list({ ...params })
```